**Q: Claude Tag keeps saying HTTP 502, "injection failed", when I ask it about Drive. We use a service account. What's broken?**

Check the scopes in the service account's domain-wide delegation entry in your Google Admin console. When that entry lacks one of the scopes that the connector requests, Google refuses the token request. Claude then reports HTTP 502 with a reason that begins with `injection failed ("<connection name>")`.

Compare the entry with the **Scopes** field of your Claude Tag Google service-account connector and add any scope that's missing. A connector with an empty **Scopes** field requests `https://www.googleapis.com/auth/cloud-platform`, so that scope has to be in the delegation entry.